Priya leads a small backend team and keeps four Claude Code sessions open. Two work in separate worktrees of one repository, one runs a long data migration, and one lives in the cloud. She spends her day re-explaining decisions from window to window.

Claude Code's cross-session messaging fits whenever one session has something another needs mid-task. For Priya, that means:

- Handing over a finding: Claude summarizes a breaking change or decision for the session working on the affected area.
- Coordinating parallel worktrees: Claude tells the other sessions what landed.
- Getting status: the migration or a test run reports back, or she asks it from the session she is watching.
- Reaching a session on another machine or in the cloud.

If the migration session runs on the same machine, Claude can also ask it for one notice when it next goes idle or exits.